**Why the stream says "An ind" a second time**

A paused response from Claude Opus 5.6 ended on the partial text "An ind". After the client sends the token back, the new stream doesn't begin with the next letter. It begins at the start of that block. A display that already printed those characters should skip them, while the code that assembles the block must take in all deltas, repeated ones included. Resumable Messages, a beta on the Claude API (`resumption-2026-10-08`), label the repeated output with `replayed: true`.